Copying from the browser's address bar, a bakery chain's developer registered the identity provider as `https://idp.example.com/`. The new order-summary service gets `401 authentication_error` on every sign-in.

Workload Identity Federation, which exchanges the provider's JWT for a short-lived Anthropic token, requires the JWT's `iss` claim to equal the registered `issuer_url` byte for byte. A stray trailing slash or a different scheme is enough to fail. This command prints the claim from a token held in `$JWT`:

```bash
jq -rR 'split(".")[1] | gsub("-";"+") | gsub("_";"/") | @base64d | fromjson | .iss' <<< "$JWT"
```

It outputs `https://idp.example.com`, with no slash at the end. The developer changes the registered `issuer_url` to exactly that string, so the two values match character for character.